**What a type checker cannot settle in a Python SDK upgrade**

No tool can say which Bedrock region a deployment really uses, whether anyone consumes its invocation metrics, or which model should serve a call ported from completions. The same holds for whether code depends on a sampling parameter, whether two casings of one header were both meant to be sent, whether to edit imports or call `httpx2.alias_httpx()`, and how the Python floor and CI matrix should change. In a move from 0.x to 1.x of the `anthropic` Python SDK for the Claude API, these are the owner's decisions, distinct from the mechanical breaking edits.